Names in the Zoom SDK and API can drift from one version to another, so a name used in a Linux Video SDK integration may not match the current one. The advised step is to validate current names before release, using either Zoom's official documentation or the `raw-docs` directories in the repo. That advice appears near the top of the Video SDK Linux 5-Minute Preflight Runbook, a file in the partner-built Zoom plugin of Anthropic's knowledge-work-plugins GitHub repository.